A private tutor keeps seeing wrong answers in a pupil's fractions homework and cannot tell whether they are slips or signs of a misunderstanding. He would like a list of known errors for the topic, what each looks like, and what to do about it.

The Oak National Academy plugin for Claude includes `misconception-miner`, which surfaces the known pupil misconceptions for a topic. It takes them from Oak's misconception graph. Every misconception is paired with how the error shows up and with a concrete teacher response.

Those two pairings match his problem. The description of how an error shows up gives him something to compare with the homework, and the teacher response gives him a next step for the session. The item is meant for requests such as asking what pupils get wrong.